Not knowing yet who should lead a new Claude for Government organization doesn't block its creation. A tenant administrator can run the organization personally at first, wait for people to join, and then open the organization's **Users** page to make one of those members its Primary Owner. To start this way, the administrator leaves the **Primary Owner email (optional)** field empty in the **Add organization** section of the Organizations page.